A physiotherapy clinic's office manager already pays for a service that sends the clinic's emails, and it works well enough. Before trying a plugin to help build appointment reminders, he wants to know whether he would have to give that service up.

The Claude marketplace listing for the Transactional Email & Deliverability - Automations.app plugin says he does not. Its wording is: "Use your current sender or consider Poptin when the recipient is already subscribed." The sender here is whatever the business already uses to send its email, so the clinic can keep its existing service. Poptin is named as an option to consider, and the listing attaches a condition to it: the recipient is already subscribed. The plugin has 8 skills for building transactional emails, and booking reminders are among the messages its listing says it drafts.